**Token counting endpoint and `transformations`**

The Claude API's Token counting endpoint honors the `transformations` field on image blocks. An embedded image marked `"oversized_image": "error"` is rejected there exactly as the Messages API would reject it, which lets you test whether it fits without resizing before running inference. Counting does not fetch images supplied by URL or file ID. It rejects them, so a marked image from either source is checked only at Messages time.